**Domain errors in the Claude Tag API**

Domain errors are the group of Claude Tag API errors raised by a request to change a Bundle's domain entries, the entries that allow or block hosts. Their messages refer to these entries as "Bundle Domains". Nearly all of them carry status `400`, including `domain_read_only` and `domain_limit_exceeded`. The one exception is `domain_already_exists`, whose status is `409`. The Claude Tag API is in beta and is available to Claude Enterprise organizations only.